A couple nearing retirement holds four separate accounts, and their adviser expects the usual question: how did each one do, and how did we do overall compared with the market?

The Portfolio Performance step of the `client-review` skill answers with a table. The skill sits in the `meeting-prep-agent` plugin of Anthropic's `anthropics/financial-services` GitHub repository. It has Claude fill in three rows: portfolio return, benchmark return and alpha, the measure of performance relative to the benchmark. The columns are five periods: QTD (quarter to date), YTD (year to date), 1-Year, 3-Year and Since Inception.

The skill calls for these figures for each account and for the household aggregate. For this couple, that means results for all four accounts plus a combined view, so the adviser can discuss a single account or the whole household over short and long periods.